# Troubleshooting: a marketplace in `extraKnownMarketplaces` won't load

In Claude Code's `extraKnownMarketplaces` setting, each `source` object says where to fetch a `marketplace.json`. Six source types load there: `url`, `github`, `git`, `file`, `directory`, and `settings`. The other four fail with one of two messages.

## `Unsupported marketplace source type`

**Cause:** the source is `skills-dir`, `hostPattern`, or `pathPattern`. These types have an effect in the administrator policy lists, `strictKnownMarketplaces` (allowlist) and `blockedMarketplaces` (blocklist):

* `hostPattern` has one field, `hostPattern`, and matches `github`, `git`, and `url` sources by host.
* `pathPattern` has one field, `pathPattern`, and matches `file` and `directory` sources by their `path`.
* `skills-dir` has no fields. The allowlist uses it to permit skills-directory plugins, and the blocklist uses it to keep them from loading.

**Fix:** if the intent was to permit or forbid something, move the object into the matching policy list. If the intent was to register a marketplace, replace it with one of the six loadable types.

## `NPM marketplace sources not yet implemented`

**Cause:** the source is `npm`, whose only field is `package`.

```json
{ "source": "npm", "package": "@acme/marketplace" }
```

**Fix:** host the marketplace file somewhere a loadable type can reach, such as a GitHub repository. Moving the `npm` object into a policy list accomplishes nothing, since both `strictKnownMarketplaces` and `blockedMarketplaces` parse it and then match it against nothing.

## Why the CLI doesn't cause these errors

`claude plugin marketplace add` never builds any of the four failing types, and it never builds `settings` either. A source that triggers one of these messages was written by hand.